**Why an MCP server cannot demand a model by name**

Servers and clients in the Model Context Protocol (MCP) may use different AI providers with different model offerings. If a server named one exact model when asking the client for an LLM completion, the client might not have it, or might favor an equivalent from another provider. Sampling, the feature behind such requests, handles this with its model preference system. The server states abstract capability priorities and can add optional model hints. Protocol version `2026-07-28` deprecates sampling, and existing implementations SHOULD move to direct integration with LLM provider APIs.